Mei builds a mobile app and depends on a backend that a colleague will generate with Claude Code. She needs the addresses her app will call settled beforehand.

Anthropic's guide "Scaling agentic coding across your organization" shows how in its well-structured REST API prompt example, which lists every expected endpoint with its HTTP method, path and purpose, in three groups. The `/api/auth` routes are all POST: register, login, logout, refresh, forgot-password and reset-password. The `/api/users` routes get, update or delete the profile and change the password. The `/api/admin/users` routes are admin only:

```
GET    /api/admin/users           - List all users (admin only)
GET    /api/admin/users/:id       - Get specific user (admin only)
PUT    /api/admin/users/:id/status - Update user status (admin only)
DELETE /api/admin/users/:id       - Delete user (admin only)
```

Mei and her colleague can agree on such a list and include it in the prompt.